# How to start the ant worker on a Mac

These steps get the `ant` CLI worker serving a self-hosted Claude Managed Agents (beta) environment from a macOS machine.

**1. Confirm the shell.** Workers run on Linux or macOS, and every one of them needs `/bin/bash` at precisely that location. The worker's `bash` tool launches that file directly and never searches `PATH`. On a Mac, the file is the system Bash 3.2, so that is the version tool commands run under.

**2. Create a working directory.** The working directory is where the worker downloads skills and where tools read and write files. Trying `mkdir /workspace` fails on macOS because the root volume is read-only. Pick a place you can write to, such as a `workspace` folder under your home directory, and create it first, since the directory has to exist before the worker starts.

**3. Point the worker at it.** Without `--workdir`, the worker uses `.`, the directory you launched it from.

**4. Supply the environment and its key.** Use the flags, or set `ANTHROPIC_ENVIRONMENT_ID` and `ANTHROPIC_ENVIRONMENT_KEY` on the host, which the worker also reads.

```bash
mkdir -p "$HOME/workspace"

ant beta:worker poll \
  --environment-id "<your environment ID>" \
  --environment-key "<your environment key>" \
  --workdir "$HOME/workspace"
```

The ID selects the environment to poll for work, and the key authenticates the worker with it.

**5. Check whether you need memory stores.** They bring host requirements of their own, and a macOS host has to be prepared for them before you can use them.